# Code review: sending a PDF to Claude on Amazon Bedrock with citations

**Change under review:** a Python script, following the Claude Academy course on Claude with Amazon Bedrock, that asks a question about `earth.pdf` and requests citations, meaning data that shows where in the PDF the answer's information came from.

```python
with open("./earth.pdf", "rb") as f:
    file_bytes = f.read()

messages = []

add_user_message(
    messages,
    [
        {
            "document": {
                "format": "pdf",
                "name": "earth",
                "source": {"bytes": file_bytes},
                "citations": {"enabled": True}
            }
        },
        {"text": "How were Earth's atmosphere and oceans formed?"},
    ]
)

response = chat(messages)
```

**File handling.** Opening the PDF with `"rb"` is correct. The document's `source` field carries the file's raw bytes, so binary mode is what the script needs.

**Document dictionary.** All four keys are in order. `"format": "pdf"` states the file type, `"name"` labels the document (here `"earth"`), `"source"` wraps the bytes as `{"bytes": file_bytes}`, and `"citations": {"enabled": True}` switches citations on.

**Placement of the citations setting.** It sits inside `document`, next to `format`, `name` and `source`, which is where it belongs. That single parameter is all that enabling the feature takes; it instructs Claude to track where it finds information and return citation data with the answer.

**Message layout.** The document part and the `{"text": ...}` question share one user message, matching the course's pattern.

**Dependencies.** `add_user_message` and `chat` are functions that the course code calls, and this snippet does not define them. Please confirm that both are available wherever the script runs.

**Verdict:** approved once those two functions are confirmed.